**What `resumption_request_changed` compares**

`resumption_request_changed` appears in `error.details.error_code` of a 400 `invalid_request_error` from Resumable Messages, a Claude Platform beta. It means something in the resuming request differs from what the resumption token allows: a field, a beta header, the user profile or a block. A different key order can count as well. A `max_tokens` value that is too low triggers the same code. Correct the request and send it with the same token.